# Asking or listening: two ways to track screen sharing in the Zoom Meeting SDK for Windows

The screen share capture example in the partner-built Zoom plugin (Anthropic's knowledge-work-plugins repository) learns about sharing in two ways. Both run through the `IMeetingShareController`, which an app gets from `IMeetingService::GetMeetingShareController()`.

| | Asking the controller | Listening for events |
|---|---|---|
| Question answered | Who is sharing now? | When does sharing start or stop? |
| SDK piece | `GetViewableSharingUserList()` | A class derived from `ZOOMSDK::IMeetingShareCtrlEvent` |
| Example's wrapper | `getSharingUserId()` | `MeetingShareCtrlEventListener` |
| Result | An `IList<unsigned int>*` of user IDs | Calls to overridden methods |

Asking takes one call. The returned list is read with `GetCount()` and `GetItem(index)`, and the example's helper reduces it to the first ID, or to 0 when nobody is sharing, the list is null or the controller is absent.

Listening takes a class of its own, written against `meeting_service_components/meeting_sharing_interface.h`. The example's listener overrides six callbacks. `onSharingStatus(SharingStatus, unsigned int userId)` reports status changes. `onLockShareStatus(bool bLocked)` logs whether sharing is locked or unlocked, and `onShareContentNotification(ShareInfo*)` logs a content change when its pointer is non-null. `onShareSettingTypeChangedNotification(ShareSettingType)` and `onSharedVideoEnded()` each print one line. The body of `onMultiShareSwitchToSingleShareNeedConfirm(IShareSwitchMultiToSingleConfirmHandler*)` holds only a comment about handling the switch from multi-share to single-share.

The example combines both on entering a meeting. It registers the listener for later changes, then asks whether a share is already under way and starts capturing if so:

```cpp
g_shareController->SetEvent(g_shareEventListener);

unsigned int sharingUser = getSharingUserId();
if (sharingUser != 0) {
    startShareCapture();
}
```